A developer who wants a policy decline from Claude Fable 5.2 retried on another model does not need to send a second request. The Claude API can do the retry within the same call, provided the developer opts in with the beta `fallbacks` parameter. Leave it out and the refusal ends the request.

```typescript
const response = await client.beta.messages.create({
  model: "claude-fable-5-2",
  max_tokens: 16000,
  betas: ["server-side-fallback-2026-07-01"],
  fallbacks: [{ model: "claude-opus-4-8" }],
  messages: [{ role: "user", content: "Summarize this week's build failures." }],
});
```

This TypeScript example cannot go through the Batches API. Amazon Bedrock, Vertex AI and Microsoft Foundry lack the parameter, and it is not listed for Claude Platform on AWS.